Fatima's logs say her bot entered the Zoom meeting, yet nobody saw it in the participant list. Her code declared victory as soon as the join call came back without an error.

The example in the Meeting SDK Bot (Linux) guide, from the partner-built Zoom plugin in anthropics/knowledge-work-plugins, treats that moment differently. When `Join()` returns `SDKERR_SUCCESS`, the bot has not necessarily joined. It then waits for the SDK's `onMeetingStatusChanged` callback, which reports the outcome. The guide notes that the implementation depends on callback handling, and that the typical approach is a condition variable with a timeout:

```cpp
std::unique_lock<std::mutex> lock(callbackMutex);
bool success = callbackCV.wait_for(
    lock,
    std::chrono::milliseconds(config.join_timeout_ms),
    [this]{ return joinSuccessful || ownerNotPresentError; }
);

return success && joinSuccessful;
```

Here `callbackCV` is a `std::condition_variable`, the callback sets the two flags, and `join_timeout_ms` bounds the wait. Fatima logs success only when this returns true.